After provisioning an environment named `my-dev-env` for Claude Managed Agents, a PHP script needs its identifier, not its name, to start sessions there. The identifier carries the prefix `env_` and is found on the object that `$client->beta->environments->create` returns. With that object assigned to `$environment` and an existing agent in `$agent`:

```php
$session = $client->beta->sessions->create(
    agent: $agent->id,
    environmentID: $environment->id, // env_...
);
```

The property being read is `$environment->id`.